`cache_read_input_tokens` on an `advisor_message` iteration is the evidence that advisor-side caching works. These iterations appear in `usage.iterations` when an executor model uses the Claude API's beta advisor tool to consult an advisor model, and advisor-side caching is enabled by the `caching` field on the tool definition. Expect the count to become non-zero on the second advisor call and on later ones. The reason is that each advisor prompt equals the previous prompt plus one more segment, so the earlier part is a stable prefix that can be read from the cache.